**Decision guide: full viewer, lite report, or an extra page**

In the claude-api skill's hill-climbing workflow (`/claude-api hillclimb`), each round of changes is scored on a fixed eval and summarized in an HTML report. Availability decides which builder runs: the full viewer, `build-report.mjs`, when it is on disk, and otherwise the lite builder, `build-report-lite.mjs`. What you can then do depends on which one you have.

**You want trends, diffs or transcript comparison.** The full viewer's `report.html` already has them. That single self-contained file, written into the flow directory, includes trend charts, each round's diff, transcripts placed side by side, and an exec-summary table.

**You want to see how each case scored across rounds.** The lite report covers this. Under its summary table are per-case rows with the primary metric for every round and links out to the trace files.

**Several flows are running in parallel.** A flow is one hill-climbing effort with its own directory under `.claude/hillclimb/`. The full viewer can tie them together by writing an `index.html` that links each child flow's report:

```
build-report.mjs --index .claude/hillclimb/
```

**Your run directory has another shape.** The full viewer accepts a small adapter, usually a few dozen lines, passed straight to `render()`. The adapter assembles `Turn[]` from raw content blocks, computes `RepResult.perf` from `usage`, and declares the metrics.

**Someone asks for a view the report lacks.** With the lite report, that might be a chart, a diff shown on the page, or a dashboard. Build it as an additional page next to `report.html`, following the report schema's rules for such pages, and leave `report.html` itself in place.